An agent, the environment that it runs in, and an organization's own resources on Claude Platform can all be written down as Terraform configuration. Once they are, a proposed edit gets reviewed, `terraform plan` shows what would change, and `terraform apply` carries it out, exactly as for the rest of a team's infrastructure. The tool that makes this possible is the Anthropic Terraform provider, a beta release that covers organization resources as well as Claude Managed Agents resources.